If a design drift report from Claude Cowork doesn't read the way your team writes, place a sample you like in the working folder, and Claude will match its structure and voice. If you aren't sure which findings deserve the closest check, put "flag anything you're not confident about" in the prompt so your review can begin with those items. The two practices are adding an example to match and asking Claude to flag uncertainty.